Halfway through a chat, an airline's rebooking assistant learns that the passenger's flight has been cancelled and needs new operator instructions. The developer has been disguising them as passenger messages. She runs Claude Fable 5 through Claude in Amazon Bedrock and isn't sure that anything better works there.

Mid-conversation system messages fit: they are system messages placed partway through a conversation. On July 15, 2026, the Claude Platform release notes corrected earlier availability notes and listed the feature as available on Claude Fable 5, Claude Mythos 5 and Claude Opus 4.8. The platforms named were the Claude API, Claude in Amazon Bedrock and Claude Models on Google Cloud (Google managed).

Her model and platform both appeared in that list. No beta header was required, so she could send the new instructions as a system message without adding one.